# Workspaces in the Claude API's beta Organization endpoints

In the Claude API's beta Organization endpoints, workspaces sit under `/v1/organizations/workspaces`, and three kinds of related resources hang from each workspace's path: rate limits, members and service account members.

Five endpoints act on workspaces themselves. A `GET` on `/v1/organizations/workspaces` is List Workspaces, and a `POST` on the same path is Create Workspace. Adding `/{workspace_id}` gives Get Workspace (`GET`) and Update Workspace (`POST`). Archive Workspace is a `POST` to `/v1/organizations/workspaces/{workspace_id}/archive`.

Rate limits come next. `GET /v1/organizations/workspaces/{workspace_id}/rate_limits` lists a workspace's rate limits. `POST /v1/organizations/workspaces/{workspace_id}/rate_limits/{rate_limit_id}` sets rate-limit overrides for one rate-limit group in that workspace, or clears them.

Members follow a collection-and-item pattern. The collection `/v1/organizations/workspaces/{workspace_id}/members` takes `GET` to list and `POST` to create. The item `/v1/organizations/workspaces/{workspace_id}/members/{user_id}` takes `GET`, `POST` and `DELETE` to get, update and delete one workspace member.

Service account workspace members repeat that shape with a different segment and identifier: list and create on `/v1/organizations/workspaces/{workspace_id}/service_accounts`, then get, update and delete on `/v1/organizations/workspaces/{workspace_id}/service_accounts/{service_account_id}`. These five carry an authentication condition. Each requires an OAuth access token with the `org:admin` scope, and Admin API keys are not accepted. The token comes from a workload identity federation rule or from this command:

```
ant auth login --scope org:admin
```